Sometimes neither the picture nor the model explains why a Model Context Protocol (MCP) tool's image is missing from a Messages API response. The request may include a tool or server recognized by the API as a health or finance service, or it may enable tool result clearing. The organization or workspace may use zero data retention, Access Transparency or customer-managed encryption keys. In each case omission is possible rather than certain for Claude's beta MCP connector with the `mcp-client-2026-11-21` header.